**How fanned-out threads run in Claude Tag**

Fan-out in Claude Tag means asking Claude in Slack to open one thread for each task on a list. Every thread created this way runs its own session, and that session has its own sandbox, an isolated workspace behind the thread. Two things follow from the separation. The tasks run at the same time, and you can review the result in each thread on its own.